**How to start with Claude Models on Google Cloud (Anthropic managed) in Python**

Claude Models on Google Cloud (Anthropic managed) is the Anthropic-operated Claude API reached through a Google Cloud project. Its Python client is in beta.

**Step 1: Complete the first-time setup.** It has three parts: subscribing through Google Cloud Marketplace, enabling two services, and having an Anthropic organization.

**Step 2: Install the SDK with the `google_cloud` extra.** Use the latest release.

```bash
pip install -U "anthropic[google_cloud]"
```

The newest major SDK versions send API version `2026-10-21`. That version refuses some requests that older code sends, so an application being upgraded may need changes to its requests.

**Step 3: Set the project and workspace.** The workspace ID starts with `wrkspc_` and appears in the Claude Console under Settings > Workspaces. The client reads it from `ANTHROPIC_GOOGLE_CLOUD_WORKSPACE_ID` and reads the project from `ANTHROPIC_GOOGLE_CLOUD_PROJECT`. Without a workspace ID or a base URL, the client raises an error.

**Step 4: Construct the client.**

```python
from anthropic import AnthropicGoogleCloud

client = AnthropicGoogleCloud()
```

**Step 5: Call it as you would `Anthropic()`.** The methods are the familiar ones, such as `client.messages.create(...)` and those under `client.beta.sessions.*`. The platform has per-feature limits, so confirm that a feature is available here before depending on it.

**Step 6: Use plain Claude API model IDs.** Write `claude-sonnet-5-6` or `claude-opus-5-6` as they stand. This platform takes no prefix in front of the ID and no `@` date separator after it.